On the Claude marketplace, the Verified developer tier marks plugins that come from developers whose identity Anthropic has verified. One plugin with that tier appears under both the Travel category and the APIs category, and its maker is Amadeus. That plugin is Amadeus Travel Builder, which helps with writing application code against the travel APIs of the same name.